The Design plugin for Claude includes `/design-handoff` and other design-system skills that are already structured to inventory components and cross-reference where they live. That structure makes them a starting point for a pattern consistency audit, the Claude Cowork task that finds existing surfaces solving a design problem before a new pattern is proposed. The plugin is not required. If an admin manages plugins and Design isn't available yet, the user can skip it, because the audit prompt works without it.